Turning a plain-language description into a deployed automation takes three steps: interpreting the request, generating the code it calls for, and deploying that code. On Agemo's platform all three happen through conversation, with Claude's code generation paired with surrounding context intelligence so the system understands what the user wants built. The platform that works this way is CodeWords.